An IT administrator at a marketing agency has members working with Chat and Cowork unified, which puts Cowork's features inside claude.ai chat. Her report shows only Cowork and Claude Code sessions, and she wants the plugin use from that new mode too.

Get Plugin Usage in the Claude API (`GET /v1/organizations/analytics/plugins`, `read:analytics` scope) reports it in `chat_cowork_unified_metrics.distinct_session_plugin_used_count`. It is the same measure as the one in `cowork_metrics`, the number of distinct sessions in which the plugin was invoked, for activity recorded while members had Chat and Cowork unified turned on.

Two cases need handling in her code. The count is null on aggregated rows or in date-range mode where it cannot be computed. And where Chat and Cowork unified is not available, the whole `chat_cowork_unified_metrics` object is left out of the response.